**Asking the user something while an MCP tool is running**

Sometimes a tool on an MCP (Model Context Protocol) server has already started when it needs a structured answer from the user, such as a confirmation before deleting items. The protocol lets the server stop mid-call and request that answer. The question appears in a form that the client renders natively, so neither HTML nor an iframe is used, and the server resumes after the user responds. This mechanism is called elicitation.